An astronomy club's observation planner queries a star catalog tool many times per night plan, and its developer would like those queries run from one script. He wants to try Claude Mythos Preview for it, and the club's other services already use Microsoft Foundry (hosted on Anthropic).

The feature he needs is programmatic tool calling, which has Claude call tools from code inside a code execution container. For Claude Mythos Preview, it is listed on the Claude API only. Microsoft Foundry, Claude Platform on AWS, and Claude Models on Google Cloud (Anthropic managed) do not list that model for it.

He can send the planner's Messages API requests to the Claude API and keep Mythos Preview, or stay on Foundry with a model listed there, such as Claude Mythos 5.2. Either way, the request needs the code execution tool at `code_execution_20260120` or later.